**`autoModeUnchecked` in `canUseTool` (TypeScript Agent SDK)**

`autoModeUnchecked` is an optional option of type `true` that the TypeScript Agent SDK passes to the `canUseTool` permission callback. It is present when Claude Code asks the application in place of auto mode's safety check. Auto mode is the permission mode in which a model classifier reviews actions such as shell commands and network requests. The app should show such a request to a person. The option relates to `askWhenAutoModeCannotCheck` and requires Agent SDK v0.3.339 or later.

```typescript
autoModeUnchecked?: true;
```